Applicants using a grant-writing assistant are days into long drafting sessions on Claude Opus 5.5. The move to Claude Opus 5.6 changes the definition of the budget-table tool, and the sessions in progress can't simply restart.

A changed tool definition can fail the Claude Opus 5.6 prefix check, which requires the `system` prompt, `tools`, and messages before a returned thinking block to be unchanged. When the edit can't be avoided and the check would fail, there are two routes. The first is to finish each session on the current model without the migration changes. The second is `"drop_block"`, the `prefix_mismatch_behavior` value in `thinking.block_binding`, sent with the header `anthropic-beta: thinking-binding-controls-2026-08-01` on each remaining request.

With `"drop_block"`, the API drops the failing blocks and the request succeeds without the reasoning in them. It is a stopgap, because dropping blocks can raise output tokens.